The URL `https://code.claude.com/docs` works as a TLS compatibility check for the Claude API, because it uses P-384, the key type that certificates for `api.anthropic.com`, `platform.claude.com`, and `claude.ai` are changing to. The request should go through the client, proxy, and TLS settings that carry the application's Claude traffic. When the handshake breaks with an error such as `wrong curve`, the fix is to enable TLS 1.3, which is recommended, or to enable the P-384 curve, `secp384r1`.